Retry logic at a parcel-locker operator repeats any request that reports a conflict. Usually the second attempt passes. Today, switching an old alert receiver back on has failed the same way twenty times.

These receivers are organization webhook endpoints, managed with the Admin API under `/v1/organizations/webhooks` (beta on the Claude API). A `409` there has two causes. In one, another request changed the organization's endpoints at the same moment, and retrying is the right response. In the other, the request would leave two enabled endpoints sharing a URL, which repetition doesn't change.

Here a newer endpoint was already enabled at the same address, so sending `"state": "enabled"` for the old one collided with it. The developer can list the endpoints to find the match, then give one a different `url`, or disable or delete the one that isn't needed. The retries should also have a cap.